**Leaving notes for people in a plugin eval case**

An author who wants to record what a Claude Code plugin eval case is for can't add a custom frontmatter key, because `claude plugin eval` treats any unknown key in `prompt.md` as an error. The keys meant for human readers are `description` and `expected_outcome`, and neither is used during a run. The case format version, `"1.1"`, is filled in for you as `schema_version`. The remaining accepted keys are `name`, `tags`, `plugins`, `runs`, `model`, `max_turns`, `timeout_seconds`, `allowed_tools`, `disallowed_tools`, `append_system_prompt`, and `env`. Plugin evals need Claude Code v2.1.269 or later.

```yaml
---
description: Checks the commit message skill
expected_outcome: A one-line summary of the change
---
```